Developers who use Claude Code in VS Code don't complete the gateway or cloud sign-in with `/login` when their Enterprise Admin Console organization routes that second sign-in through its identity provider, Google, or Microsoft Entra ID. They do it from a terminal, and those behind an Amazon Bedrock proxy begin the conversation again once it's done. The command to run is:

```text
claude auth login --organization-gateway
```